**Each summary Claude gave me looks fine alone, but across my 50 agreements they're organized differently. Does that count as a problem?**

It does. When Claude summarizes multiple legal documents, consistency is a success criterion: the structure and approach should stay the same from one summary to the next. Claude can follow a predetermined format, and standardized summaries are easier to compare.

While you review the batch, check conciseness as well. Each summary should condense its document to the essential points without losing important details. That criterion has two halves, so a summary can miss it by running long with inessential material or by cutting something important.